`Add-AppxProvisionedPackage` replaces the standard package of Claude Desktop on third-party (3P) with the offline package when a Windows device has one installed package that is provisioned and has an older `Version` than the offline package. Remove nothing. Have each signed-in user select **☰ > File > Exit** in Claude Desktop, back up each user's data, and then run:

```powershell
Add-AppxProvisionedPackage -Online -PackagePath <path to offline .msix> -SkipLicense
```

Users get the new version after they next sign in to Windows.